**Q: I figured the import would gather everything in one go: my own projects, the ones colleagues shared with me, plus my claude.ai history. Right?**

No, it's narrower than that. The import from Claude for Government Web into Claude Desktop can't bring over projects that other people shared with you. It also can't import anything from claude.ai or from other AI assistants.

What it does copy is your conversations from Claude for Government Web, their attached files, and the projects you created, with their instructions and the files you added to them. Files that other people added to your projects stay behind, and so do files that you added to someone else's project.